Snake_case field names from the Claude API's wire format are stored in the C# SDK's `Anthropic.dll` in a way that the `strings` utility does not surface, so probing the DLL for them leads nowhere. A developer who knows the wire name converts it to PascalCase, writes that as a property, and lets a compile verify it. Applied to two common fields, `output_tokens` becomes `OutputTokens` under `Usage`, and `stop_reason` becomes `StopReason`.

```csharp
var outputTokens = response.Usage.OutputTokens; // wire field: output_tokens
var stopReason = response.StopReason;           // wire field: stop_reason
```